An operations engineer has inherited an image generation service that runs on Cerebrium. She has three doubts: whether the settings file is written correctly, whether the machines suit the job, and how capacity should grow and shrink with traffic. She wants advice that has been checked.

Her three doubts line up with what the Cerebrium Skills plugin claims to offer. Its listing in the Claude marketplace says the plugin comes "with verified cerebrium.toml, hardware and autoscaling guidance." The file `cerebrium.toml` is the first subject, hardware is the second, and autoscaling is the third. The word "verified" is the listing's own description of that guidance.

The plugin's skill, named `cerebrium`, lists writing or fixing `cerebrium.toml` and choosing hardware and regions among its uses. She can add the plugin through "Add to Claude" at claude.com/marketplace/plugins/cerebrium-skills.